**How request fields are spelled when PHP sends a JSON schema to Claude**

A Claude API request body in JSON spells its fields `max_tokens` and `output_config`. The Claude PHP SDK writes the same settings as camelCase named arguments, so the token limit becomes `maxTokens: 1024` and the structured output setting, which holds the JSON schema that Claude's reply must follow, becomes `outputConfig:`. Filling that setting with a raw schema needs two classes from one namespace, `Anthropic\Messages`: `OutputConfig` and `JSONOutputFormat`, the latter with JSON in capitals.

```php
use Anthropic\Messages\JSONOutputFormat;
use Anthropic\Messages\OutputConfig;

$message = $client->messages->create(
    model: 'claude-opus-5-6',
    maxTokens: 1024,
    messages: [['role' => 'user', 'content' => 'Which plan? John wants the Enterprise plan.']],
    outputConfig: OutputConfig::with(format: JSONOutputFormat::with(schema: [
        'type' => 'object',
        'properties' => ['plan_interest' => ['type' => 'string']],
        'required' => ['plan_interest'],
        'additionalProperties' => false,
    ])),
);
```